**When the camera is missing from a view during testing**

Suppose a view served by an MCP server uses the camera, and the camera isn't available while the developer tries the server in Claude. Losing some device features in views is something to expect and plan around at this stage. It comes with the way the server was added for testing: by URL, as a custom connector, ahead of submission to the Connectors directory.